Anthropic-managed storage and Enterprise Frontier Safeguards (EFS) both offer a route to the Cyber Verification Program when a Legacy ZDR workspace has no data retention exemption that covers it. Requests that need the program should come from a workspace that uses one of the two and has the program turned on. EFS is in beta and keeps stored prompts and responses in the organization's own cloud account. The exemption is Anthropic's authorization to use Claude Fable or Claude Mythos models under Legacy ZDR.